**Questions and answers: the Claude Cookbook cost optimization guide**

**What is it?**
"Cost Optimization on the Claude API" is a Claude Cookbook notebook published on August 9, 2026. It shows how to run agents on frontier models at production cost, using evals to guide the work and trying the Claude API's cost levers individually.

**Where does the method come from?**
It is the checklist Anthropic's Applied AI team uses with builders who need API spend under control without a drop in product quality.

**What is the first lever after the baseline is measured?**
Prompt caching. With caching, tokens from earlier turns are reused on later ones, which avoids reprocessing them.

**What has to exist before caching or any other lever is applied?**
A working use case on a capable model, an eval, and a baseline measurement. The notebook's own default is `claude-opus-5`.

**What do I need to run it?**
An Anthropic API key stored as `ANTHROPIC_API_KEY=your-anthropic-api-key` in a `.env` file in the notebook's directory, plus Anthropic's Python SDK and a few other packages:

```python
%pip install --upgrade anthropic matplotlib pillow python-dotenv

import anthropic
from dotenv import load_dotenv

load_dotenv()
client = anthropic.Anthropic()
```

**Should I run every cell?**
Usually not. Executing the whole notebook from top to bottom costs roughly $40 in API credits. Live runs are recommended only when you want to experiment with the inputs.